Consider a release pipeline that first publishes a plugin and then gives it to a team working with Claude in Slack. Those are two jobs for two APIs. Publishing, like any later edit to the plugin's contents, uses the Plugins API. Giving it to the team means adding it to a Claude Tag Bundle, which loads plugins into Claude's sessions, and that uses the Bundle plugins endpoints of the Claude Tag API (beta, Claude Enterprise only). The same endpoints serve a version-controlled plugin list and the task of stopping a plugin from loading.